**What does the server actually look at before letting a tool run, and does anyone double-check it?**

Under the `auto` permission policy in Claude Managed Agents (beta), the server evaluates each call on its own before it runs. It considers context such as the tool, the call's input, the calls the agent made earlier, and your intent, meaning what you asked for. Two `bash` calls in one session can therefore get different results.

A call the server determines to be safe is allowed. One it evaluates as high-risk is denied. When it reaches no determination, the call pauses for your approval.

Nobody double-checks the allowed calls: no person reviews them, and their effects might not be reversible. For any tool whose calls a person must see first, set `always_ask` on that tool instead.